Cache sharing in Claude's prompt caching has a platform-dependent scope. A cached prompt prefix never passes from one organization to another, no matter how exactly their prompts match. The Claude API, Claude Platform on AWS and Microsoft Foundry draw a second boundary at the workspace, and every workspace there builds a cache of its own. Amazon Bedrock and Claude Models on Google Cloud (Google managed) stop at the first boundary: they isolate caches by organization only.